**Q: Which commands in Anthropic's HR Plugin handle policy questions and headcount numbers?**

Two separate slash commands do. For policies, `/policy-lookup` finds and explains company policies, with PTO, benefits, expense, travel and remote work as the topics it lists. For numbers, `/people-report` generates headcount, attrition, diversity or org health reports.

Both commands in Anthropic's HR Plugin run standalone: paste handbook content for policy lookup, or upload data for people reports. With MCP connectors, policy lookup can use a knowledge base, and people reports can use an HRIS for live data.